**Q: All our Claude for Government compliance calls started returning 400 and we can't create a new key. Did our key expire? And can we still kill an old one that leaked?**

Compliance API keys never expire, so check with your tenant administrator, who can turn off the **Compliance API** setting on the Claude for Government tenant Config page. With that setting off, every call to `/gateway-api/v1/compliance/activities` returns a 400 error, even with keys that were valid before the change. Nobody can create a key for this API in the organization or tenant admin portal either. You can still deal with the leak: listing and revoking existing keys keeps working in both portals, so revoke the exposed key on the page where it was created.